A university library's search service returns fifty hits with full abstracts for every question. After Tomás, the library's developer, connects it to Claude Desktop on third-party (3P), some hits vanish and long abstracts end mid-sentence.

His service sits behind the built-in `websearch` server with `provider: "custom"`, which has a fixed response contract. The server at `customUrl` must answer within 15 seconds with a 2xx status and a JSON body in this form:

```json
{"results": [{"title": "...", "url": "...", "snippet": "..."}]}
```

Claude Desktop drops any result that lacks a `url`, uses no more than 10 results, and cuts each `snippet` at 1,000 characters. Before Claude Desktop 20.10192.0, the cut comes at 600 characters. Tomás gives every record a link, returns only the ten best matches, and moves the key sentences to the start of each snippet so they survive on older installations too.